**How does a Zoom Rivet chatbot respond to a slash command?**

The multi-client example in the Zoom plugin's rivet-sdk skill registers each command with `chatbotClient.webEventConsumer.onSlashCommand(name, handler)`, where `chatbotClient` is a `ChatbotClient` instance. The first argument is the command name, and the second is an async handler. The handler receives an object from which it can take `say`, the function that sends a reply, and `payload`, which the example's `channels` command reads for `payload.userId`. The `help` command needs only `say`:

```javascript
chatbotClient.webEventConsumer.onSlashCommand("help", async ({ say }) => {
  await say("Rivet bot ready.");
});
```